Usage billed as Agent SDK usage is one of the things a subscriber's included Claude Platform balance pays for. A run gets billed that way when you start `claude -p` or a Claude Agent SDK program yourself, authenticated with an API key from your linked Claude Console organization. In that setup, the cost comes out of the monthly API credits provided by a Max, Ultra, or Team plan. Runs launched by the Claude Code GitHub Action, an IDE extension, or the Claude desktop app are excluded.